**Can my chat UI show a Claude Managed Agents reply as it's being written, or only once it's finished?**

You can show it as it's being written, using event deltas. In Claude Managed Agents, event deltas are live previews of the agent's response text. They arrive on the session event stream while the model is still generating that text.

For a chat interface, this means that your client reads the session event stream and displays the previewed text as it comes in. Your users can begin reading a long answer before the model has completed it, and they don't have to watch an empty panel until the full response exists.